The validity requirement for the certificate authority (CA) certificate of an MCP tunnel in Claude Enterprise has two parts. Any CA certificate that you bring must be within its validity period. The certificate option named "Your own CA" adds a second condition: more than 90 days of validity must remain. That extra condition applies only to that option.